**If I press Esc when a background MCP task asks me a question in Claude Code, can I still answer it afterwards?**

Yes. From Claude Code 2.1.325, Esc on a background MCP task's question means "answer later". Nothing is sent to the MCP server, and the question stays in `/tasks` for you to come back to. The same release also made sure Claude is told when an MCP task is waiting for your answer, so it can point you to `/tasks`.